**Import of `@anthropic-ai/sdk/lib/tools/CompactionControl` fails after going to 1.0.0. New path?**

There is no new path. Version 1.0.0 of the Claude TypeScript SDK, the first to use API version `2026-10-21`, deletes that module together with the tool runner's `compactionControl` option. Remove the import. If you also pass `compactionControl` to `client.beta.messages.toolRunner()`, TypeScript flags it as an unknown property, since the runner's parameters type doesn't include it.

The option was dead before this release: it stopped working in v0.129.0, where passing it threw an `AnthropicError`. To have conversations summarized, use server-side compaction, which runs inside the API and is turned on with the `compact-2026-01-12` beta and a `compact_20260112` edit in `context_management`.